**Q: If a turn gets refused in Claude Managed Agents, does the agent keep working on the task, or does it stop?**

It stops. In Claude Managed Agents, a refusal ends the current turn, and the session then goes idle. The agent doesn't carry on with that turn past the point of the refusal.

This means an idle session doesn't by itself tell you that the work finished normally, since a refused turn leads to the idle state as well. When the `session.status_idle` event comes in, look at `stop_reason.type` and `stop_details.type`. A value of `refusal` in either field means that the turn ended because it was refused.